**Q: On GKE, can I upgrade the `cma-sandboxes` chart now and leave my pinned 0.1.0 images for later? I assumed old images would simply keep working.**

Not with the 0.1.0 dispatcher. Release 0.1.0 of the Claude Managed Agents sandboxes uses the `v1alpha1` Agent Sandbox API alone, and on GKE its dispatcher image (the `cma-dispatcher` deployment) does not start under a newer chart. The exception is when `gke.sandboxAPIVersion` is set to `v1alpha1`.

Move your pinned digests, or `image.tag` if you set it, in the same `helm upgrade` that moves the chart. This applies both to pinned digests and to mirrored or self-built images left under the old tag. Before you upgrade, also plan the cluster's migration to `v1beta1`, which must happen before GKE 1.37.2-gke.1325000 removes `v1alpha1`.